**We want live output from our support agent, which uses the tool runner in the Anthropic Java SDK. Will it keep executing tools, and can I trust the arguments it passes along?**

Tool execution continues. Calling `toolRunner.streaming()` gives you one `StreamResponse` (the SDK's handle on a stream of events) for each turn of the conversation, and the runner still invokes your tools.

Trust the arguments only partly, because the runner treats two kinds of bad call differently. When `max_tokens` cuts off a tool call, the runner skips it. When a call's input is invalid JSON, the runner executes it anyway. Your tools are therefore the place to catch that second case: each one should inspect its input before doing any work.